**How to prepare a prompt eval and collect Claude's responses (Python)**

These instructions cover the first three steps of a prompt evaluation (eval) workflow, the five-step process for measuring how well a prompt for Claude performs. At the end you will hold a set of question-answer pairs ready for scoring.

**1. Write the baseline prompt.** Start with the prompt you want to improve. It can be simple, since its job is to be the starting point for testing. A Python f-string with a placeholder for the input is enough:

```python
prompt = f"""
Please answer the user's question:

{question}
"""
```

**2. Build the evaluation dataset.** Gather sample inputs to merge into the prompt. This template has one input, `question`, so the dataset is a collection of different questions:

```python
dataset = [
    "What's 2+2?",
    "How do I make oatmeal?",
    "How far away is the Moon?",
]
```

You can write the records by hand or have Claude generate them. Three are enough to learn the process, while a real-world evaluation might use tens, hundreds or even thousands.

**3. Run every record through Claude.** Merge each question with the template to get a complete prompt:

```python
complete_prompts = [
    f"""
Please answer the user's question:

{question}
"""
    for question in dataset
]
```

Send each complete prompt to Claude and store the response next to its question. The first pair might be "What's 2+2?" with the answer "2 + 2 = 4". Continue until every question in the dataset has a response. The remaining two steps are grading those pairs and revising the prompt.